Andrew Lee, CEO of the Claude-based automation startup Tasklet, described a shift in what agents are used for. “2025 was the year of coding agents,” he said in Anthropic's case study on Tasklet. He followed with a forecast on his company's behalf: “We think 2026 will be the year of general purpose knowledge work agents.”